**As I remember the Claude 3 days, Sonnet asked follow-up questions and Opus filled in the blanks. Right?**

You have it reversed. A reference answer (the expected response used for grading) in the evaluation of the Claude Cookbook's Retrieval Augmented Generation guide, published July 2, 2024, drew the distinction the other way. Opus was more likely to ask the user for missing information, while Sonnet tended to infer reasonable values on its own.

Both were tendencies rather than fixed rules, and the statement describes the older Claude 3-era Opus and Sonnet models, not current ones. The distinction mattered in the recorded run: a generated answer that failed to capture it was marked incorrect by the Claude 3.5 Sonnet judge.